A platform architect is comparing coding assistants, and his main worry is that none of them can reach the internal services his company has built over the years. He asks what tipped the choice for another large software company.

For HubSpot's engineering team, the deciding factor was Claude Code's support for the Model Context Protocol (MCP), which allowed the team to connect Claude directly to HubSpot's existing services and internal systems. HubSpot had evaluated multiple AI tools and identified Claude as one of the preferred solutions in its AI tech stack. Francesco Signoretti, Engineering Lead on HubSpot's Developer Experience AI team, recalled in HubSpot's Claude case study: "When Claude Code came out with Model Context Protocol (MCP) first-class citizen support, we were excited to give it a go."